**Lab exercise: measure the rebuild floor of a memory store**

*Setting.* You are about to hill-climb a Claude-powered app, editing one prompt round by round against a fixed eval. The prompt does not answer the eval cases itself. It stochastically builds a memory store, and the eval scores reads against that store. The same exercise applies to a retrieval index or a synthesized corpus: any flow in which the artifact you score is generated from the artifact you tune.

*Procedure, before round 1.*

1. Leave the baseline prompt exactly as it is.
2. Build the memory store from it two or three times.
3. Score every build in the same way.
4. Note the spread between the build scores.

*Reading the result.* That spread is your floor. An edit to the prompt has shown an effect only when its score change clears it.

*Why the usual confidence interval does not give you this number.* A rep is one repeated run of the eval. When each variant gets a single build and all reps read it, the interval describes only the noise of scoring one fixed store. The variation from build to build is sampled once per variant, so no gate in the loop sees it, and it can be the larger of the two terms.

*Decision.* Compare the spread with the effect that one edit could plausibly have. If the spread is bigger, choose one of two fixes. Build K times for each variant and compare means pooled across builds, or move the lever you tune closer to the score. Raising the rep count on a single build leaves the build variance unseen.